Fatima works on three tickets at once, each in its own conversation with Claude in VS Code. Dozens of times a day she opens the list of past conversations and hunts for the neighboring one.

The Claude Code VS Code extension provides Next Session and Previous Session for this kind of hopping. Next Session switches to the session below the current one in Session history, and Previous Session switches to the one above it. Neither has a keyboard shortcut.

Both commands require Claude Code v2.1.339 or later with the **New Look** setting on. New Look changes the design of the chat panel and the sessions list. To turn it on, Fatima searches VS Code's settings for `claudeCode.newLook`, selects the **User** tab, checks the box, and runs **Developer: Reload Window** from the Command Palette in each open window.